Callers moved to a lower role in self-hosted Claude Managed Agents can see only the things that they created, which is worth planning for in an upgrade to 0.20.0 from 0.17.0 or earlier. The move can be unavoidable: the release won't start if everyone gets `admin` through a `*` group pattern or `default_role`, so only named groups may keep it. Startup also fails until a publicly known credential is replaced, namely the sample server API key `<pick-a-strong-server-api-key>`.